An agent built on Claude Managed Agents needs a route to each thing it must read. A founder's code arrives as a GitHub resource on the session or deployment. Sites, competitor pages, news and other live public information come through `web_search` and `web_fetch`, both already part of the toolset. Exports, samples and docs the founder already holds are attached as Files or pasted into the kickoff message. This triage is Q3, "Inputs", in `references/interview.md` of Anthropic's launch-your-agent skill. The question reads "What does it need to read or know to do this well?", and the guide treats it as the heart of the configuration.